"Provenance in results" is one of the criteria for a good legal MCP (Model Context Protocol) connector in CONNECTORS.md, the connector guide of Anthropic's Claude for Legal repository. It means that a connector's results should carry three things: where the material came from, the date it was retrieved, and a citation-ready identifier. The Claude for Legal plugins tag every citation by source, and the guide says a connector should make that tagging possible.